A 3D-print shop has a quoting agent that works through uploaded part specs, and its developer wants a ping whenever the agent waits for input. Claude Managed Agents webhooks do this. They are a beta feature requiring the header `managed-agents-2026-04-01`, and an endpoint subscribed to `session.status_idled` hears when the agent is awaiting input.

Each delivery carries the event `type` and `id` rather than the full object. The developer noticed this and wrote "zero data retention" in the project notes. That line has to go. The zero data retention (ZDR) status of Managed Agents, webhooks included, is "Not eligible", and small payloads do not change it. Sessions are stateful resources whose transcripts persist until deleted.

The sole exception is self-hosted Managed Agents under Legacy ZDR. Any other setup cannot get ZDR.